**Allowing some Anthropic web access while limiting the rest**

A website owner may welcome one kind of automated visit from Anthropic and want to limit another. That choice is possible because Anthropic divides the work among different robots, an arrangement meant to provide transparency and choice to site owners. Collecting public web data for model development belongs to ClaudeBot. Fetching content at the direction of Claude's users belongs to Claude-User. Searching the web belongs to Claude-SearchBot. Those three names cover the robots that Anthropic operates for these purposes.